The Zoom plugin's Raw Recording guide, part of Anthropic's knowledge-work-plugins repository, ranks platforms by how well they support raw recording, meaning the capture of unprocessed audio and video frames from the Zoom SDK. Linux, Windows and macOS are marked "Primary". iOS and Android are marked "Light". For each of these five platforms the guide lists the Zoom Meeting SDK and the Zoom Video SDK. Web is the exception, with no native support.